**I fixed everything I pass *into* the client for `anthropic` Python SDK 1.x. Does the switch away from `httpx` also reach what the SDK gives back?**

Yes. The SDK's HTTP layer in 1.x is `httpx2`, a fork of `httpx`, and these are now `httpx2` types:

- `APIStatusError.response`
- `APIConnectionError.request`
- `.http_response`, `.headers` and `.url` on raw and streaming responses
- the `request` and `response` arguments that your `http_client` event hooks receive
- the class given as `cast_to=httpx.Response` on the low-level `client.get/post/...` methods

Their attributes are identical to those of the old `httpx` objects, so code that only reads values from them keeps working. What needs attention is any `isinstance` check or annotation that names the old `httpx` class.